A procurement specialist receives an NDA from an overseas vendor, governed by the law of a country her company's legal team has never set positions for. She wants to know whether an automated first pass can still be relied on.

The nda-review skill in Anthropic's commercial-legal plugin (anthropics/claude-for-legal) applies the governing-law and restrictive-covenant positions recorded in `~/.claude/plugins/config/claude-for-legal/commercial-legal/CLAUDE.md`, the team's configuration file. Its triage, the sorting of an NDA into GREEN, YELLOW or RED, rests on those recorded positions.

The skill warns that legal rules vary materially by jurisdiction, naming the enforceability of non-competes, non-solicits, fee-shifting and choice of law. When an NDA involves a jurisdiction outside the team's configured posture, Claude is told to flag that in the output and to note that the triage may not transfer as written. The vendor's NDA is exactly such a case.